Some MDM (mobile device management) products accept a complete configuration profile, and a complete profile is also useful for trying Claude Code managed settings locally on macOS. The anthropics/claude-code repository offers a community-maintained example for both cases, with no guarantee that it is supported or correct. Two values in it are placeholders that a deployer should swap for their own: `PayloadOrganization` and `PayloadUUID`, where `uuidgen` produces the new UUID. The profile, inside `examples/mdm`, is:

```
macos/com.anthropic.claudecode.mobileconfig
```